**Unreadable `deny`, `ask`, `soft_deny` and `hard_deny` lists**

`permissions.deny` and `permissions.ask` guard the grants beside them in Claude Code managed settings (v2.1.282 or later). While either list can't be read at all, Claude Code withholds `allow` and `additionalDirectories`, so the grants never apply without their accompanying restrictions. The report names each withheld grant and the list that couldn't be read. The `autoMode` block works similarly with a broader trigger: a `soft_deny` or `hard_deny` list that is unreadable, or that lost an invalid entry, withholds `allow` and `environment`.